The webinar "Building with MCP and Claude Code: Sentry's 0 to 1 Story" is meant for two audiences: people who are just getting started with Claude Code, and people who want to scale an existing implementation of Model Context Protocol (MCP). It includes a Q&A on scaling agentic AI in an organization, with answers coming from both a customer practitioner and Anthropic's Applied AI team. The session is offered on demand on claude.com.